Which result tells you whether a long job was still in progress when the conversation got summarized? With async tools on the Claude API, a call such as a slow data export can accumulate several results over time, and threshold compaction (beta) can write its `compaction` block in the middle of that sequence. Consider only results placed ahead of the block and choose the newest. The call is running at the block when that `tool_result` has `status: "running"`.